**Design note: a refusal-retry layer for Claude across cloud platforms**

**Purpose.** Our layer retries refused Messages API requests on another model using fallback credit. A refusal hands back a token, and a retry presenting it is charged as if the fallback model had held the conversation from the beginning. The token may additionally let that model finish a partial answer.

**Platforms.** The feature is in beta everywhere it is offered: Microsoft Foundry, Claude Platform on AWS, Amazon Bedrock and Amazon Bedrock (bedrock-runtime), Claude Models on Google Cloud (Anthropic managed and Google managed), and the Claude API. Because Amazon Bedrock and Google managed Claude Models on Google Cloud lack workspaces, the token there is bound to the caller identity, and our retries keep that identity.

**Models.** Support covers `claude-opus-5`, `claude-opus-5-5`, `claude-opus-5-6`, `claude-sonnet-5-5`, `claude-sonnet-5-6`, `claude-fable-5`, `claude-fable-5-1`, `claude-fable-5-2`, `claude-mythos-5-1` and `claude-mythos-5-2`.

**Continuation path.** If `stop_details.fallback_has_prefill_claim` is `true`, the refused `content` goes at the end of `messages` as one assistant message. The fallback model resumes from it, and completed server tool runs are not repeated. In Python we remove tool calls lacking a result, then strip trailing whitespace from a final text block:

```python
blocks = [block for block in content if block.type != "tool_use"]
if blocks and blocks[-1].type == "text":
    blocks[-1] = blocks[-1].model_copy(update={"text": blocks[-1].text.rstrip()})
message = {"role": "assistant", "content": blocks}
```

**Exception.** Requests that use Resumable Messages bypass this path. They retry on the other model with the resumption token, which grants an equal credit.